# Two kinds of project, two kinds of delete

Projects in a Claude Enterprise organization come in two forms, and the Compliance API's Delete project endpoint treats them differently. A *classic project* bundles chats (`is_coordinated` is `false`). A project in the *new projects experience* is one ongoing conversation that holds remote sessions (`is_coordinated` is `true`). Either delete requires the `delete:compliance_user_data` scope and cannot be undone.

**Classic projects must be emptied first.** While any chat is attached, the endpoint refuses with a 409 whose error type is `invalid_request_error`, and whose message asks you to delete or detach all chats and try again. The remedy is to find the chats with `GET /v1/compliance/apps/chats?user_ids[]={user_id}&project_ids[]={project_id}`, remove each through `DELETE /v1/compliance/apps/chats/{claude_chat_id}` or move it out of the project from claude.ai, and repeat the project delete. The `project_ids[]` filter works only alongside at least one `user_ids[]` value, which List organization users supplies. Cowork scheduled tasks in a classic project survive the delete. No Compliance API endpoint removes them, so the task's owner has to do it in claude.ai.

**New-experience projects take their contents along.** The delete covers the project, its remote sessions, its attachments, and the memory Claude keeps for it, and it stops any session still running. On success, the API no longer returns those items and the stored content is then erased, although some content can be left behind.

**Upgraded projects connect the two forms.** Upgrading a classic project moves most of the owner's cloud sessions in it to the new project, where Delete project can remove some of them. A chat that loses its session stays, and Get chat messages still returns its messages, but it can stop accepting new ones and lose content that only the session held. Delete chat is the call that removes it.